A 3D-printing shop keeps its slicing software and job folders on a workstation beside the printers. The owner wants an agent to prepare print files there and check the queue, and she assumes that means installing the model on that workstation.

With a self-hosted sandbox in Claude Managed Agents (beta), Claude stays on Anthropic's side and determines which tool to call next. What runs on the workstation is a worker, a program she runs herself. The worker carries out the agent's bash and file tool calls on her machine and sends each result back. It can also serve custom tools, so a queue check could be one of them. Memory stores are downloaded to `/mnt/memory/`, and the worker syncs them.

On Claude Platform on AWS and Claude Models on Google Cloud (Anthropic managed), only sessions in a cloud environment can use memory stores.